**Drug Protocols and Device Protocols Compared**

The clinical-trial-protocol skill in Anthropic's anthropics/healthcare repository drafts preliminary protocols for both drugs and medical devices. Its Step 2 instructions to Claude branch by intervention type at several points.

| Protocol content | Drugs | Devices |
|---|---|---|
| Immediate risks | Common adverse events by frequency and severity, cited; serious adverse events; graded organ toxicities | Procedural risks (infection rates, bleeding); malfunction rates; immediate complications |
| Long-range risks | Chronic toxicities (cumulative organ damage), immunosuppression, secondary malignancies, reproductive risks | Chronic foreign body reaction, late device failure, long-term tissue changes |
| Study phase (4.1) | Phase 2 or 3 | Pivotal |
| Justification for Dose (4.3) | Phase 1 MTD/RP2D, Phase 2 dose-finding, PK/PD modeling, preclinical data (animal studies, HED calculation), prior clinical data, route and frequency rationale, specific citations | Device specifications and settings, procedure specifications such as surgical technique or implantation approach, rationale for procedure timing or frequency |

MTD is the maximum tolerated dose, RP2D the recommended Phase 2 dose, PK/PD pharmacokinetics and pharmacodynamics, and HED the human equivalent dose. The phase may also be given as N/A.

Some requirements apply to both kinds of protocol. Each lists 5-10 specific immediate risks, meaning those that occur during or soon after the intervention, and covers risks from study procedures like biopsies, imaging contrast and blood draws. Each names 3-5 long-term risks and admits unknown risks if the intervention is novel.

The remainder of subsection 4.1, Overall Design, is also common. It says whether the trial is randomized or single-arm and controlled or uncontrolled, who is blinded and at what level, and what allocation ratio and stratification factors (if any) apply. It describes every arm, the number and geographic spread of sites, the enrollment, treatment, follow-up and total durations, and sample size per arm and overall.